**`sha256` in a Claude Code `archive` plugin source**

The `sha256` field holds the digest of the zip that an `archive` plugin source points to in `marketplace.json`. It is written as 64 hex characters, in uppercase or lowercase. When the field is set, Claude Code refuses a download that doesn't match the digest.

```json
{
  "name": "formatter",
  "source": {
    "source": "archive",
    "url": "https://artifacts.example.com/formatter-2.0.0.zip",
    "sha256": "6bfa50e3d2e00c052b46abe51fff89346ac803e45771f76dcf6df1ab74cca5e1"
  }
}
```